At least one full year separates the release of this Sonnet model from its possible retirement: it was released on June 30, 2026, and retirement will come no sooner than June 30, 2027. A team planning its migration schedule can therefore count on the model until that second date. The model is Claude Sonnet 5, called with `claude-sonnet-5` on the Claude API, and Claude Platform lists its status as Active (legacy).